A senior counsel at a hotel group finds it irritating that his drafting assistant raises questions instead of producing the letter he asked for. He could write a firm paragraph himself in ten minutes, so he wonders what the delay buys him.

The demand-draft skill in the claude-for-legal litigation-legal plugin states its own answer. Its purpose is to take a completed intake and produce a sendable draft, but it says most of its value lies in refusing to draft until privilege, waiver, admission and settlement-communication posture have been consciously addressed. The failure mode it names is "a letter that waives privilege or constitutes an admission because no one paused to check." The questions the counsel is seeing are the pre-draft gate, the checklist step that forces this pause before Claude drafts.